# Worked example: giving a Claude Tag channel a custom toolchain

Dana is an Owner in an organization on a Team plan. One Claude Tag channel needs a toolchain that isn't among the tools pre-installed in Claude Code cloud sessions.

**Step 1: create a shared environment.** A shared environment is a cloud environment that is available to every member of the organization, and on Team and Enterprise plans an Owner can create one. Dana opens the **Cloud environments** page in admin settings, adds an environment, and writes a setup script that installs the toolchain. A setup script runs before Claude starts working.

**Step 2: check the network level.** Each environment has a single network access level that decides which outbound connections its sessions may open. Dana's new environment starts at **Limited** with **Allow package managers** checked, so package registries and other allowlisted domains are reachable.

**Step 3: connect the channel.** Dana has two options:

| Option | Where |
| :- | :- |
| Make a shared or self-hosted environment the organization's default environment | claude.ai/admin-settings/claude-code |
| Pin an environment to the channel | Claude Tag admin settings |

Only this channel needs the toolchain, so Dana pins the new environment to it and leaves the organization's default alone.

**Step 4: adjust the network later.** Some time afterward, Dana needs the environment to reach another domain. For one of her own environments she would open it for editing and use the dialog's **Network access** selector. This environment is shared, so that dialog shows it read-only, even to an Owner. She returns to the **Cloud environments** page in admin settings and makes the change there.